A reply to an email shows higher intent than an open, although both mean that the contact is actively aware of the seller's organization. Attendance at a meeting means more: the relationship is established, and the type of meeting, for example a demo or a QBR (quarterly business review), should be noted. These readings of email and meeting activity come from the Contact Signals guide, a reference file in the contact-research skill of the partner-built Common Room plugin for Claude.